At a logistics startup, the routing team and the support-bot team both build on the Claude API inside one company account. The finance lead can't tell which team spent what, and a developer has started a spreadsheet matching key names to owners.

Workspaces in the Claude Console organization solve this. A workspace partitions API keys, spend limits, rate limits, and usage reporting inside that one organization, so each team's keys and usage sit in their own compartment. The usual layout is one workspace per team or one per environment. The startup could create `routing` and `support-bot`, or split by `production` and `sandbox` instead.

An organization admin can script this with the Admin API, using `client.beta.organization.workspaces.create()` in the Python SDK (`anthropic>=1.1.0`). That API requires an admin credential and isn't available for individual accounts.